Classifying each offering comes before creating user profiles for two kinds of platform on the Claude API: those that offer end customers Enterprise Frontier Safeguards, and those that offer them zero data retention on certain models. A user profile lets Anthropic tell an end customer's requests apart from other traffic, and the result of the classification determines the number of profiles that the platform needs.